Whether the user approved measurement runs decides how a Claude API cost change gets written up. With approval, the report compares the cost per task that was expected against the one observed and says if the pass rate held. Without it, only the expected savings and the published quality cost can be given, and the same holds for a tradeoff lever (budgets, effort, model choice, multi-model architectures) that still lacks an eval. `/claude-api cost-optimize` treats the first kind as applied and measured and leaves the second as proposals.